**Q: It turns out the employee actually works in a different state than the one we gave for the termination review. I suspect the analysis may not hold anymore. Right?**

Right. The `termination-review` skill in the employment-legal plugin of Anthropic's claude-for-legal repository states a jurisdiction assumption. The review assumes the employee's jurisdiction as given in Step 1, where the basic facts are collected, along with any defaults from the Jurisdictional footprint in the plugin's `CLAUDE.md` configuration.

The skill warns that employment rules, final-pay timing, release requirements and notice obligations vary materially by jurisdiction. If the employee works in a different state or country, or if choice of law is contested, the analysis may not apply as written.